**Core Maintainer inactivity in the MCP project**

A Core Maintainer of the Model Context Protocol (MCP) project is reviewed by the Lead Maintainers after 6 months without participation in governance or technical decisions. The Lead Maintainers may move that person to emeritus status, which keeps recognition but holds no duties or privileges. Core Maintainers should say early when their availability drops.